**Rolling back a prompt that regressed**

Suppose v1 of an agent's prompt was evaluated against a labelled test set, v2 shipped, and a regression turned up. In Claude Managed Agents the rollback is to pin sessions to version 1, using version pinning on `sessions.create`; `agents.update` is the other call involved. This is server-side prompt versioning, taught in the April 2026 Claude Cookbook piece "Managed Agents tutorial: prompt versioning and rollback".